The `caller` field of a client `tool_use` block identifies programmatic tool calling on the Claude API. It names the `code_execution` block whose running code issued the call, meaning that Claude did not make the call directly. The response resembles a turn with a deferred server tool, but the code has already started and is paused. Sending `tool_result` blocks, along with the `id` from the response's `container` field, resumes that execution.